**I found safety evaluations for Claude Fable 5, but I've been hunting for the separate Claude Mythos 5 report with no luck. Every model gets its own, right?**

Not in this case. Claude Fable 5 and Claude Mythos 5 have a single system card between them. That system card is the document in which Anthropic sets out the safety evaluations and deployment decisions for both models:

https://www.anthropic.com/claude-fable-5-mythos-5-system-card

If that is the document you already opened for Claude Fable 5, you have the Claude Mythos 5 material too. Claude Mythos 5 has the same specifications and pricing as Claude Fable 5, but it is offered separately for defensive cybersecurity workflows. Only organizations verified through Anthropic's verification programs, such as the Cyber Verification Program, can use it.